All outbound traffic at Oksana's health-records company passes through a corporate proxy that inspects TLS. She read that gateways disqualify a Claude Code session from the HIPAA configuration, and she is drafting a request to let developers bypass the proxy. The HIPAA configuration is the Claude Enterprise setting for organizations that handle protected health information and have a Business Associate Agreement with Anthropic.

The bypass isn't needed. Sessions that go through a corporate HTTPS proxy remain eligible, as long as the proxy can reach the required hosts, such as `api.anthropic.com`, `claude.ai`, `claude.com`, and `platform.claude.com`, over HTTPS on port 443. Because her proxy inspects TLS, she can have its certificate trusted through Claude Code's custom CA certificates setup.

The ineligible case is different: an LLM gateway, a Claude apps gateway, or any custom `ANTHROPIC_BASE_URL`.